A practice using Anthropic's privacy-legal plugin (claude-for-legal repository) might have the `Cross-matter context:` flag globally on, yet still need to record whether reading across matter folders is permissible for one particular matter. The same record should say who may see that matter's files and, where its confidentiality level is heightened or clean-team rather than standard, why. The matter-workspace skill gives these three points a home in the `matter.md` template, under the heading "Notes on confidentiality".